**Is there one place in Claude Enterprise where I can see how our security settings look overall?**

Yes. Anthropic announced in the Claude changelog that Security Center is now generally available on Claude Enterprise. Security Center is a single page that shows where your organization's security settings stand. The screenshot in the changelog entry gives a sense of it: an organization settings page with a user inventory and a tally of 13 of 16 security controls passed. The changelog entry, titled "Security Center is now generally available," lists the product as Claude and the account type as Enterprise.